**We run support out of a ticketing tool and keep account records in a CRM. Am I right that Anthropic's Customer Support plugin gets different information from each one?**

Yes. In the Customer Support plugin from Anthropic's knowledge-work-plugins repository, the ticketing system is what the plugin calls the support platform, and adding it supplies ticket history and customer context. Adding your CRM supplies account details and contact information. Past tickets therefore come from the support platform, while the account record and who to contact come from the CRM. Both are additional data sources that you add through your Claude settings.